A recipe and nutrition assistant picks its backup model from a config file, and someone recently changed that entry. Since then, retries of refused requests have come back from the Claude API as 400 errors of this form, with the backup model's name filled in:

```text
fallback_credit_token: is not valid for model `{model}`
```

The assistant sends the token from fallback credit, a beta (header `fallback-credit-2026-07-01`) that credits a retry for what the refusing model read from its cache. The error means that the model named in the retry isn't a permitted fallback model for this refusal.

There are two fixes. The developer can point the retry at one of the permitted fallback models and keep the token, or stay on the newly configured model and drop the token from the request.